# Team FAQ: rolling out Claude Code in Claude Desktop

**Our Macs are a mix of Intel and Apple Silicon. Do we need two downloads?**
One is enough. Claude Desktop for macOS is a universal build that runs on both.

**Some of our Windows laptops have ARM64 processors. Which installer do they use?**
That depends on the Windows version. The standard Windows download supports x64 processors and also ARM64 on Windows 11. An ARM64 laptop that runs Windows 10 takes the separate ARM64 installer.

**Can Linux developers join in?**
Claude Desktop for Linux is available in beta for Ubuntu and Debian, installed with apt or from a .deb package.

**Will the Code tab work with the tools we already use?**
A session, which is one conversation in the **Code** tab, can be connected to external tools such as GitHub, Slack, and Linear.

**Where do people find those connections?**
Click the **+** button next to the prompt box. Connectors are available there, together with skills, plugins, and file attachments.

**Can Claude work with other applications on the computer?**
Yes, you can let Claude open apps and control your screen from within a Code tab session.

**A developer has several sessions open. Can Claude help keep track of them?**
It can. You can let Claude check on the other sessions, message them, or archive them.